Code in the session can use the GitHub and Sentry credentials yet read neither, which limits what an instruction injected through error text could do with them. Proxies produce this result: the GitHub token is added by a git proxy, while the Sentry tokens are added by the MCP proxy, so the credentials remain outside the sandbox. This arrangement is part of the Sentry autofix quickstart built on Claude Managed Agents, found at `managed-agents/sentry-autofix`.